To test his prompt for the Claude API, a teaching assistant named Oluwaseun keeps a document with the same instructions pasted over and over, each copy followed by a different student question. Every wording change means editing all the copies.

A prompt evaluation workflow, which scores a prompt across many sample inputs, handles this with a template. In Python, he can write the prompt once as an f-string with a placeholder where the input belongs:

```python
prompt = f"""
Please answer the user's question:

{question}
"""
```

The `{question}` placeholder is filled in, or interpolated, with each question from his eval dataset, the collection of sample inputs used for testing. The instructions live in one place while the questions vary, so revising the prompt means changing a single template and running the dataset again.